# Troubleshooting: a conversation is missing in the Claude Code VS Code extension

**Symptom:** You want to resume an earlier conversation with Claude and can't find it.

**Where to look first:** The extension stores each conversation as a session. Click **Session history** at the top of the chat panel, then click a conversation to resume it. When that button isn't visible, click the Claude icon in the Activity Bar, which opens the sessions list. If neither list shows the conversation, work through these causes.

**Cause 1: it was archived.** A session that has had no activity for 14 days moves to **Archived sessions** by default. Turn off any filters, then expand **Archived sessions** at the bottom of either list.

**Cause 2: a different folder is open.** Both lists cover only the folder that is open now. Open the folder in which you began the conversation and look again.

**Cause 3: it began on claude.ai.** Those sessions are in the **Cloud** tab, which was the **Web** tab before v2.1.333.

**Cause 4: you use the `claudeProcessWrapper` setting with an older extension.** Update the VS Code extension to version 2.1.304 or later to see the missing conversations.

**Cause 5: it was deleted.** By default, Claude Code deletes sessions after 30 days. Archiving gives no exemption, since archived sessions are deleted as well. An older conversation that none of the earlier checks turns up may be gone.